A tutoring application learns, several turns into a session, that Claude should begin giving hints instead of full solutions. The new instruction can be delivered at the system level without rewriting the top-level system prompt and without altering the cached prompt prefix that precedes it. On Claude Platform, an instruction added at such a point is known as a mid-conversation system message.